Finishing an incomplete skill registration in the Claude Plugins API takes another upload of the same files, and the failed endpoint decides its form. A failed Create a version, whose stored ID is in `details.plugin_version_id`, is repeated after any `retry-after` delay. A failed Create a plugin should not be repeated, because the answer would be `409 plugin_name_taken`; add a version to the plugin named by `details.plugin_id`. Neither `x-should-retry: false` nor a `processing` scan should stop this first re-upload after `registration_pending`.